An events agency is reusing its conference-planning Slack channel for a different client. Priya, an Owner, wants Claude's notes and scheduled reminders from the last event gone, but the team wants to keep the channel and its message history.

Claude Tag, the product that runs Claude in Slack, keeps a scope for each channel, which holds its instructions and the access applied there. Priya opens the channel's page in the Claude admin settings, opens the **⋯** menu, and chooses **Remove this scope**.

That deletes the channel's sessions and transcripts recorded up to that moment, including threads still in progress, so unfinished work should be wrapped up first. It also deletes the channel's memory, its routines (scheduled and run-once tasks), and artifacts published from it to claude.ai. The Slack channel itself is unchanged, and Claude stays in it unless someone first runs `/remove @Claude`.